**Worked example: a multi-page recipe planner with web-artifacts-builder**

Suppose a user on claude.ai asks for a recipe planner with several views and a shopping list that updates as recipes are chosen. The web-artifacts-builder skill from Anthropic's anthropics/skills GitHub repository sets out five steps for this kind of build, and the example follows them in order.

*Step one, initialize the frontend repo.* The skill's command pattern is `bash scripts/init-artifact.sh <project-name>` followed by `cd <project-name>`. With the project named `recipe-planner`, that becomes:

```bash
bash scripts/init-artifact.sh recipe-planner
cd recipe-planner
```

The new React project has Node 18+ compatibility, because the script auto-detects and pins the Vite version.

*Step two, develop.* The planner's views and shopping list are written by editing the code that the script generated.

*Step three, bundle.* All of the code is gathered into a single HTML file:

```bash
bash scripts/bundle-artifact.sh
```

*Step four, display.* The bundled file is shared in the conversation so that the user can view the planner as an artifact.

*Step five, test, which is optional.* This step comes last for a reason that the skill states: testing upfront adds latency between the request and when the finished artifact can be seen, so in general it should be avoided. In this example, no test runs before the planner is presented. If the user then reports that the shopping list fails to update, or simply asks for a test, that is the point at which the skill has Claude test the artifact.